# How to read an organization's enforced settings with the Claude Compliance API

This procedure retrieves the settings currently in force for one organization, after all policies are applied.

**1. Find the organization's UUID.** It is the only path parameter, `organization_id`. The organization has to be part of your API key's organization hierarchy. An unknown organization, or one outside that hierarchy, produces a 404.

**2. Send the request.** The `anthropic-version` header goes with the call, and `x-api-key` is an optional header. Values in angle brackets are placeholders.

```http
GET /v1/compliance/organizations/<organization UUID>/settings
anthropic-version: <version>
x-api-key: <API key>
```

**3. Read the top level.** The response has the `type` `"effective_organization_settings"` and holds `organization_id`, `api_keys` and `settings`.

**4. Look up a setting.** Entries in `settings` are typed objects, such as Boolean, Integer or String. A Boolean entry is a single true/false flag with `type` `"boolean"` and a `name`. For example, `analytics_api_enabled` says whether the Analytics API is on. For a Claude Console organization, `api_workbench_feedback_collection_enabled` says whether members can rate responses in the Workbench and pass that feedback to Anthropic.

**5. Review the keys.** The `api_keys` array lists the Compliance API keys configured for the organization hierarchy, oldest first. Every entry has the `type` `"compliance_api_key"`, and secret values never appear.

**6. Compare with care.** The result can differ from what is configured in the admin console, and it ignores limits from a member's role. The labels shown in organization settings can change and can vary between organizations, so match entries on `name`.